**`POST /v1/responses` is outside Claude's OpenAI compatibility**

`POST /v1/responses` is the endpoint of OpenAI's Responses API, and Anthropic's OpenAI SDK compatibility layer does not support it. That layer, which lets an official OpenAI SDK call Claude models for testing and comparison, expects Chat Completions requests instead, sent to `POST /v1/chat/completions`. In the OpenAI Python SDK, a Chat Completions request is made with `client.chat.completions.create`.